Finding out which attached skills Claude actually runs in Slack channels, how often each one runs and which are never used is possible from Claude Tag analytics. According to the changelog for Claude Code 2.1.311, that information lives in a newly added Skills view, accompanied by Usage links in admin settings.